In `discovery` mode, a SPIFFE federation issuer registered with Anthropic's Workload Identity Federation depends on an OIDC discovery endpoint for the trust domain. Anthropic reads the discovery document from that endpoint, so it must be served at a publicly reachable HTTPS URL, and the URL is subject to Anthropic's constraints on URL fields. SPIRE deployments meet the requirement by running the SPIRE OIDC Discovery Provider. Other SPIFFE issuers configure their own discovery endpoint.